A graphic designer browsing Anthropic's collection of Claude skills on GitHub notices several typefaces she likes and wonders what terms they come under. The answer is in THIRD_PARTY_NOTICES.md, the file of the anthropics/skills repository that gives attribution notices for third-party software that may be contained in portions of the product. It lists fonts such as IBM Plex Mono, JetBrains Mono, Geist Mono, Lora and Work Sans, each with its own copyright line, and states that they are licensed under the SIL Open Font License (OFL) Version 1.1. The file then reproduces the full text of that license, dated 26 February 2007. She can find her typeface in the list, note its copyright holder, and read the preamble, definitions, conditions, termination clause and disclaimer below it.